**Bug ticket: dropped-block counter jumps after the history is trimmed**

*Component.* A Python coding assistant on the Claude API, model Claude Fable 5.1, tested in `drop_block` mode. In that mode the API removes thinking blocks that fail the preserved-thinking check (a match between a block's `signature` and the conversation sent before it) and lists them in `input_transformations`.

*Observed.* Our dashboard shows more lost blocks for long sessions than the `distinct_dropped_blocks` value from `drop_block_probe.py`, the replay script. That value is the turns of reasoning a conversation lost. The script prints it per conversation with `first_break_turn` and the patterns seen.

*Cause.* The counter deduplicates on position:

```python
seen.add(entry["path"])
```

Our harness removes the oldest turns once a session grows. Truncation and compaction shift the surviving blocks to new indices. A block that was already dropped then comes back under a different `path` and is counted a second time.

*Fix.* Use `path` only to look the block up in the body we sent, then key on the block's own content. That is `signature` for a `thinking` block and `data` for a `redacted_thinking` block.

```python
block = resolve_path(sent_body, entry["path"])  # our own lookup helper
key = block["signature"] if "signature" in block else block["data"]
if key not in seen:
    seen[key] = entry["path"]   # path kept for debugging
```

`seen` becomes a dict, with one instance per conversation. This mirrors the script, which identifies a drop by the block and still stores the path in its record.

*Follow-up.* Client-side truncation is itself an edit to earlier turns and invalidates later thinking. It needs its own ticket.